**Cleaning up the temporary forward proxy entry on a running MCP tunnel**

After the Anthropic egress rule of a live Claude Enterprise MCP tunnel has been pointed at the HTTP forward proxy, the stopgap entry added earlier for that proxy should come out of the Helm chart's values. The cleanup is narrow: only the forward proxy is removed, and every other entry beside it is kept. The place to make this deletion is `networkPolicy.egress.mcpServers` in `values.yaml`, after which the change gets applied to the running stack.